`client.beta.organization.external_storage.create()` in the Anthropic Python SDK registers a bucket through the Admin API for customer-owned storage, part of Enterprise Frontier Safeguards (beta). For Google Cloud Storage it takes a `display_name` and a `provider_config` dictionary, and it returns an External Storage, Anthropic's record of the bucket, from which you read the ID and status.

```python
client = anthropic.Anthropic()

storage = client.beta.organization.external_storage.create(
    display_name="Claude retention",
    provider_config={
        "type": "gcp",
        "project_number": "123456789012",
        "bucket_name": "acme-claude-retention",
        "region": "us-east5",
    },
)

print(f"id: {storage.id}")
print(f"status: {storage.status.type}")
```